`tool_choice={"type": "tool", "name": "get_weather"}` forces a call to one tool, and Claude Opus 5.6 rejects it with a 400 error. The Python SDK replacement marks the definitions in `tools` as strict, uses `auto`, and names the tool in the prompt. Marking every tool strict suits only custom tools whose schemas fit the JSON Schema limitations.

```python
client.messages.create(
    model="claude-opus-5-6",
    max_tokens=1024,
    tools=[{**tool, "strict": True} for tool in tools],
    tool_choice={"type": "auto"},
    messages=[{
        "role": "user",
        "content": "What is the weather in Paris? Use the get_weather tool.",
    }],
)
```